**Does the token go in the YAML?**

A developer connecting a Claude Managed Agents assistant to a gym's booking system has an access token and a repository of resource definitions. Agents and environments are described there in full, so he assumes the token belongs in the file for its container too.

It does not. For `ant apply` (Anthropic's `ant` CLI, 2.18.0 or later), a vault file such as `vaults/team.yaml` holds only `display_name`, plus optional metadata. It defines the vault, which is the container, and never a credential.

```yaml
# vaults/team.yaml
display_name: Booking team
```

Credentials have their own beta command, `ant beta:vaults:credentials create`, where the secret goes in the required `auth` field. Send that body with `printf '%s' "$body" | ant ...`, since a here-string can place it in a temp file. A vault file kept outside `vaults/` needs `type: vault`.